A developer of a lesson-planning agent adds temporary "give the teacher an update" instructions to the conversation, then writes cleanup code that deletes each one from the history after Claude replies.

The cleanup is unnecessary on the Claude API when the instruction is a turn-scoped system message, available in beta. Such a message lasts until the next user message by virtue of its `clear_at` field:

```python
messages.append(
    {
        "role": "system",
        "content": "Say in a few words what you're doing, then continue.",
        "clear_at": "next_user_message",
    }
)
```

In Anthropic's Python pattern for reminding a quiet agent, nothing is removed. Each reminder stays in `messages`, which has two benefits: the prompt cache keeps matching, and later thinking blocks stay valid. The developer can drop the deletion step and only ever append. The pattern's requests send the betas `thinking-display-updates-2026-08-18` and `mid-conversation-system-clear-at-2026-08-21` through `client.beta.messages.create`.